Staff surveys at an advertising agency keep mentioning paperwork, slow research and endless redrafts, so the HR manager looks for evidence that AI has eased such complaints elsewhere. Anthropic's case study on TRY, Norway's largest communications group, reported several relevant effects of Claude Enterprise. Research processes that previously took days were completed in hours. First-draft quality improved, so fewer revisions were needed. On the business development side, TRY had increased capacity to respond to RFPs (requests for proposal) and new business opportunities. The case study also said the reduced administrative burden on creative and strategic staff created opportunities for professional development in AI-augmented workflows and led to greater job satisfaction through focus on more meaningful work. These are the case study's claims about TRY.